A few minutes after a test request, a platform should see a file in its Cloud Storage bucket that wasn't there before. That file shows the request reached the bucket, which needs confirming before real end-customer traffic starts under Enterprise Frontier Safeguards (EFS, beta) on Claude Models on Google Cloud (Google managed). The very first request should be such a test. For a `us` bucket, the listing below looks in the right location, the `slab/` prefix.

```bash
gcloud storage ls --long --recursive gs://YOUR_BUCKET_US/slab/
```